**Five analysis populations compared: Section 9.3 in the clinical-trial-protocol skill**

The clinical-trial-protocol skill in Anthropic's anthropics/healthcare GitHub repository drafts preliminary clinical trial protocols. Its Step 4 reference file, `04-protocol-operations.md`, has Claude write Section 9.3, Populations for Analyses, in about 50 lines. Three populations are always defined, and two are added if applicable.

| Population | Who is included | Role |
|---|---|---|
| Intent-to-Treat (ITT) | Every randomized participant, with no exclusions | Primary efficacy population |
| Modified ITT (mITT), if applicable | Randomized participants who received at least one dose | Primary efficacy if specified, or supportive |
| Per-Protocol (PP) | Participants who completed the study per protocol | Supportive efficacy |
| Safety | Participants who received at least one dose or partial dose | Primary population for all safety analyses |
| Evaluable, if applicable | Participants with valid baseline and post-baseline measurements for a specific endpoint | Sensitivity analysis for that endpoint |

ITT and Safety assign people to groups in different ways. ITT follows the treatment assigned at randomization, whatever was actually given, which the skill calls a conservative approach that preserves randomization. The Safety population is analyzed as-treated, meaning by the treatment actually received.

The mITT population leaves out people who were randomized but never dosed, such as someone who withdrew consent before dosing. Making it primary requires a justification, for example "Participants never dosed have no opportunity to benefit".

PP membership has three conditions: receiving a set share of planned doses (≥80% is the example), completing all required efficacy assessments, and having no major protocol deviations affecting efficacy. The protocol must specify what counts as major. PP estimates the treatment effect under ideal adherence.

Section 9.3 ends by assigning roles: ITT (or mITT if specified) for primary efficacy analyses, Safety for safety analyses, and PP for supportive efficacy analyses.